A patent triage run without database access can cover only the patents and applications a user has named or that come up in conversation, and its reader needs to know that. The disclosure must say that Solve Intelligence Patents, USPTO Patents Full-Text, EPO Espacenet, Google Patents, PatSnap and every other corpus went unsearched, and that a structured search across the in-scope jurisdictions is required before relying on the triage for a launch decision. The claim-chart first pass still goes ahead. This fixed notice, headed "No patent database search was run," is prescribed by the freedom-to-operate skill `fto-triage` in Anthropic's ip-legal plugin (claude-for-legal repository).